# Comparing the I/O calls added for mods in Claude Code 2.1.333

Mods, the extension code that belongs to Claude Code plugins, reach the network, the model and storage through `$` calls. Version 2.1.333 extended all three areas.

## Reading a result whole or in pieces

| Area | Streaming call | Additions to the existing call |
|---|---|---|
| HTTP | `$.http.stream` reads a response body as it arrives | `$.http.fetch`: `{ base64 }` request bodies, `timeoutMs` (up to ten minutes), `redirect: "manual"` |
| Model | `$.model.stream` reads a completion piece by piece as it is written | `$.model.complete`: `schema` for JSON replies, `thinking` for extended thinking |

Both streaming calls let a mod start on the output before all of it is there. Results from `$.model.complete` also name the model that answered.

## Writing only if nothing has changed

Compare-and-set is a pattern in which code reads a version, then asks for a change that applies only if the version still matches. Files and the key store both gained it, and both use the option `ifVersion`.

| | Files (`$.fs`) | Keys (`$.store`) |
|---|---|---|
| Where the version comes from | `$.fs.stat` returns a `version` | Reading a key with its version |
| Calls that accept `ifVersion` | `$.fs.write`, `$.fs.remove` | `set`, `delete` |

For the store, a `set` or `delete` with `ifVersion` acts only while the key stands at that version. The `$.fs.remove` call is itself new in 2.1.333, along with `$.fs.rename`, `$.fs.copy` and byte writes on `$.fs.write`.